**Session registration with `srt-win`**

`initialize()` registers a session with `srt-win` in Anthropic Sandbox Runtime (srt) on Windows (alpha), and every session counts as running, whatever it was given. A command wrapped with no session behind it registers itself for as long as it runs, which costs one more acquisition of `srt-win`'s lock per such command. This matters because the profile read grant changes only while no session or command of the user is running.